"I keep getting whole solutions, and I forget them by the next day," a biology graduate student tells his lab mate. He writes analysis scripts with Claude Code and would rather do some of the thinking himself, though he has no time to write everything from scratch. The Learning Output Style plugin for Claude Code addresses this. It turns on a learning mode in which Claude pauses at meaningful decision points, the places in a task where a real choice must be made, and asks the user to write 5-10 lines of code instead of handing over a complete solution. For the student, each request is a short piece of work, 5-10 lines, placed where a decision matters. He writes those lines himself as part of the session.